After delivering her first AI workshop to colleagues, history teacher Beatrix noticed that she had spent weeks thinking about how to teach others and little time on her own skills. She had been through all of the trainer materials and wanted somewhere to keep learning for herself.

Claude Academy points trainers in her position to AI Fluency for pK-12 Educators. Someone who has finished the AI Fluency for pK-12 Train the Trainer kit, meaning the deck, the facilitator guide and the learner workbook, can revisit AI Fluency for pK-12 Educators at any time to keep deepening their own practice. Beatrix uses the Train the Trainer kit when she leads colleagues through the 4D Framework, and she returns to AI Fluency for pK-12 Educators whenever she wants to work on her own fluency.